# Code review: a Claude Code fallback chain

A fallback chain is an ordered list of models that Claude Code tries when the primary model cannot serve a request. The proposed settings change:

```json
{
  "fallbackModel": ["claude-sonnet-5", "claude-haiku-5-5", "opus", "fable"]
}
```

The author's description reads: "Keeps us working through rate limits. I'll verify it with `/status`."

**Comment 1: the fourth entry is dead.** Claude Code removes duplicates, keeps three models, and ignores the rest. Suggested version:

```json
{
  "fallbackModel": ["claude-sonnet-5", "claude-haiku-5-5"]
}
```

Model names and aliases are both valid entries, and `"default"` expands to the default model.

**Comment 2: rate limits don't trigger it.** A switch can happen when the primary is overloaded, unavailable, or returns another non-retryable server error, when the model isn't available to the account, or when an LLM gateway rejects the request with its own 400, 401, 402, or 403. Claude Code can also change models when a safety classifier flags a request. Rate-limit and transport errors, Anthropic API authentication and request-size errors, and a denial by the organization's policy check all keep the current model.

**Comment 3: `/status` won't show the chain.** Nothing confirms it at startup either. The notice that appears in an interactive session at the moment of a switch is the first visible evidence.

**Comment 4: behavior to document.** A fallback lasts for one turn, and the next message returns to the primary. Anyone launching with `claude --fallback-model sonnet,haiku` overrides this setting for that session.